**Is the `flagged-messages` CLI profile limited to the terminal I create it in?** I assumed my other scripts on the same machine wouldn't notice.

They can be affected. On Claude Platform, this command signs you in and gets an access token for reading a Safety Case's flagged messages through the Safety Cases API (beta, part of the Compliance API):

```bash
ant auth login --profile flagged-messages --scope flagged_messages:read
```

Signing in makes `flagged-messages` the active profile for every client on your computer, not for one terminal. The token has the `flagged_messages:read` scope and does nothing except read flagged messages, so any other request that uses it fails. You also need the admin role in your Claude Console organization. Once the reads are done, log out of the profile and switch back to the one you used before.